Renee manages a small catering company, and on event days a supplier's last-minute email can change everything. She uses Claude Duet (research preview), the proactive agent that watches the apps she has connected and messages her when something needs attention. One afternoon she wondered whether she could stop looking at her inbox entirely.

For time-critical mail, she shouldn't. Claude Duet looks at connected accounts at set intervals. Between tasks, it checks those apps every few hours. An urgent message can land in the gap between two checks, and Claude Duet can miss it.

Renee can keep Claude Duet's notifications on so its messages reach her phone, and rely on it for the morning brief and routine follow-ups. On a day when an hour's delay would hurt, she still opens her email herself.